# Why a Claude Tag channel's safeguard lives in Terraform state

Terraform compares the configuration you write with the state it recorded at the last apply. That difference decides how deletion protection works on `anthropic_beta_claude_tag_slack_channel`, the resource in Anthropic's Terraform provider that manages one Slack channel in Claude Tag. The Claude Tag API is in beta and is open only to Claude Enterprise organizations.

**What is guarded.** Destroying the resource takes the channel out of Claude Tag together with its sessions and memory, and nothing brings them back. You can trigger that destruction in three ways: by running `terraform destroy`, by deleting the resource block, or by changing the `slack` argument that holds Slack's workspace and channel IDs.

**How the guard works.** The `deletion_protection` argument is on unless you turn it off, and imported channels get it too. As long as it is `true`, each of those three actions fails at the plan stage.

**Where the value comes from.** The provider looks at the value held in state and ignores what the configuration says at that moment. Suppose one commit sets `deletion_protection = false` and also edits `slack`. State still holds `true`, so the plan fails. The `false` has to reach state through an apply of its own, and the removal follows in a later apply.

**What passes the guard.** Protection does not block a `removed` block or `terraform state rm`. Both are the ways to keep a channel in Claude Tag while Terraform lets go of it. With `terraform state rm`, order matters: run the command before deleting the resource block.